**Stable ordering across effort levels**

Stable ordering is a rule for Claude API effort sweeps, the tests that replay one sample of requests at several `output_config.effort` levels. The full sample is sent at one level, in a fixed sequence, and completed before the next level starts with the same sequence. Levels are not interleaved. The rule exists to make prompt cache reads comparable from one setting to the next.